A product manager notices that users try her app's new summarize button once or twice and then forget it. She wants a name for the problem and an explanation. Orly Stern Izhaki, VP of Product, AI Works Platform at monday.com, used the phrase "AI dust" for monday's own early AI features. Izhaki described them as automations sprinkled onto existing workflows without being embedded in them and without changing the product's fundamental value proposition. In Izhaki's words, "Our features helped users summarize text and categorize information, but they weren't creating sustained usage patterns." The conclusion at monday.com, reported in an August 2026 claude.com article, was that the company needed to move from adding AI to product features to building AI natively into the platform.